The incomplete block, meaning the block that was left unfinished when a turn paused, has its own place in the usage of Resumable Messages (beta on the Claude API). On the resuming request it counts toward `input_tokens`. Complete blocks are treated differently when prompt caching is in use: those up to a cache breakpoint count as cache writes or cache reads.